**Which flag turns on non-English handling for a Managed Agents agent? I can't find one.**

You can't find it because there's nothing to enable. Claude's multilingual support is always on in Managed Agents, and it is always on in the Messages API as well. You also don't need a special model for it: the capability is available on every Claude model, so the one you already chose can take input and produce output in other languages. What you do control is the language of the reply. Claude infers it from the conversation, but a production application should state the target language explicitly, and the system prompt is the most reliable place for that instruction.